**Annotated trace: three iterations of a Python tool runner loop**

This trace follows the Claude SDK tool runner (beta) in Python. Assume that `get_weather` is a tool defined with `@beta_tool`, and that Claude calls it on the first two turns and answers in text on the third.

```python
runner = client.beta.messages.tool_runner(
    model="claude-opus-5-6",
    max_tokens=1024,
    max_iterations=10,
    tools=[get_weather],
    messages=[{"role": "user", "content": "Compare the weather in Oslo and Lima."}],
)

for turn, message in enumerate(runner):
    if message.stop_reason != "tool_use":
        continue
    if turn == 0:
        runner.set_messages_params(lambda params: {**params, "max_tokens": 2048})
    elif turn == 1:
        tool_response = runner.generate_tool_call_response()
        if tool_response is not None:
            runner.append_messages(
                message,
                tool_response,
                {"role": "user", "content": "Answer in two sentences."},
            )
```

Every iteration has the same shape: the runner sends its current state to the Messages API, yields the response, waits for the loop body, and then checks whether the message history changed.

**Turn 0.** The body raises `max_tokens` to 2048. In Python, `set_messages_params()` adjusts request parameters without taking over message history. The runner sees unmodified history and a tool call, so it appends the assistant message and the tool result itself.

**Turn 1.** The body calls `append_messages()`, which tells the runner that you are managing history. The automatic append is skipped and your state is used unchanged. For that reason the call passes three things in order: the assistant message, the tool result computed by `generate_tool_call_response()`, and the follow-up instruction.

**Turn 2.** The stop reason isn't `tool_use`, so the body does nothing. With history untouched and no tool calls in the message, the loop exits.